The reason code `high_risk`, paired with the nested type `"deny"`, tells a Claude Managed Agents client that the server evaluated the call under the `auto` permission policy, judged it high-risk and denied it. The tool does not run, and your client cannot override the denial. A `bash` call that tries to delete a directory can be reported like this:

```json
{
  "type": "agent.tool_use",
  "id": "sevt_01pqr...",
  "name": "bash",
  "input": { "command": "rm -rf /workspace/reports" },
  "evaluated_permission": "deny",
  "evaluation": {
    "type": "auto",
    "evaluated_permission": { "type": "deny", "reason_code": "high_risk" }
  },
  "processed_at": "2026-03-25T14:05:12Z"
}
```